**Q: An older tutorial says the way to make Claude reason is `thinking.type: "enabled"` plus `budget_tokens`. Is that still the right starting point for a new project?**

No, that advice is out of date. The combination is called extended thinking, and it is now a deprecated legacy feature of the Claude API. Claude 4.7 and later models do not support it at all: a Messages API request to one of them that sets `"enabled"` with `budget_tokens` is rejected with a 400 error. For a new project, use adaptive thinking, which is the recommended alternative. The tutorial's approach still applies to earlier models that lack adaptive thinking, where a fixed token budget is how you get thinking.